The capacity spreadsheet for a ski resort's guest messaging tool has one tab for monthly cost and another for traffic per minute. The developer who made it treats the two as unrelated allowances and cannot tell what ties them together on the Claude API.

The link is the usage tier. A usage tier is the level under which the Claude API organizes an organization's limits, and every tier comes with both kinds:

* **Spend limits:** the maximum monthly cost for API usage
* **Rate limits:** the maximum number of requests per minute (RPM) and tokens per minute (TPM)

Her organization is placed on a tier automatically and can move to a higher one over time. She can therefore plan the cost tab and the traffic tab together, as two parts of one tier. The current values are in the Claude Console, at `https://platform.claude.com/spending/spend-limits` and `https://platform.claude.com/spending/rate-limits`.